**What Claude Code and Claude Desktop ask for on Google Cloud**

Claude Code and Claude Desktop request the same two values when connecting to Claude Models on Google Cloud (Google managed): the Google Cloud project ID and a region. `global` is a region value that can be used. This connection step comes last, after the project has been made ready and the person's own account has access to call Claude.